# Questions and answers: Claude Cowork, HIPAA, and the Compliance API on Enterprise plans

**Does a HIPAA-ready Enterprise plan put Cowork under the Business Associate Agreement (BAA) automatically?**
No. The Primary Owner must first apply the HIPAA configuration to Claude Code (local mode) and Cowork (local mode). After that, the BAA covers Cowork sessions in Claude Desktop. Until then, Cowork is available but not covered under the BAA.

**What does the organization give up by applying that configuration?**
Cowork in the cloud, meaning sessions that run on Anthropic's infrastructure, isn't available once the configuration is applied.

**Which Cowork sessions appear in the Compliance API?**
Sessions via Claude, Claude Desktop, and Claude Mobile are captured in it.

**Can admins delete the history of a local session?**
Not centrally. A local session runs on the user's computer, and Cowork stores its conversation history there. Anthropic's standard data retention policies don't govern that data. Claude Enterprise admins can retrieve the content through the Compliance API, but deletion endpoints for local sessions aren't available yet.

**How does retrieval work after HIPAA is enabled?**
When an organization has enabled HIPAA and also turned on the Compliance API, Anthropic captures the Cowork sessions running on members' computers, which lets the organization retrieve them through the API.

**How far back does that retrieval go?**
The Compliance API returns sessions from the most recent 30 days. A shorter organizational retention period narrows the window: with a 14-day retention period, for instance, it returns sessions from those 14 days.